Background checks, outbound network controls, organization-controlled devices, company-domain accounts, API keys replaced at least every seven days, and phishing-resistant multi-factor authentication (MFA) make up a set of six controls that an organization must be able to attest to. Fitting the description of an in-house red team, a testing firm, a smaller firm, or a government red team is a further step, and approval still isn't assured afterward. This is what Anthropic asks of applicants for Red Team Access in the Cyber Verification Program (CVP) for Claude.